Adding or removing a tool partway through a Claude Fable 5.2 conversation doesn't require editing `tools`. The change can go in a message with `role: "system"`, which helps the history stay append-only as the prefix check on thinking blocks requires. If the change names a tool by reference, the `mid-conversation-tool-changes-2026-07-01` header handles it on supported platforms. On Microsoft Foundry, Claude Models on Google Cloud (Anthropic managed), Claude Platform on AWS, and the Claude API, the beta header to send is `inline-tools-2026-09-15`. This beta feature is named mid-conversation tool changes.